**Comparing an organization setting before and after a change**

An organization rename is logged by the Claude Compliance API with the old and new names as strings, and a change to organization capabilities is logged with the old and new values as arrays of strings; null is possible in both cases. These come from the `name` and `capabilities` entries in the `updates` array of a `claude_organization_settings_updated` activity at `GET /v1/compliance/activities`. What the setting held immediately beforehand is in `previous_value`, and what it held immediately afterward is in `current_value`.